`ChatMessage.Send`, `ChannelMessage.Send`, and `Chat.Create` are the three Microsoft permissions that Claude needs to start chats and send messages in Teams through the Microsoft 365 connector. Like other permissions a tenant has approved for the connector, they can be revoked by a Microsoft Entra administrator. Revoking is done from the **Permissions** page of the **M365 MCP Server for Claude** app in the Microsoft Entra admin center.